The director of a rural literacy nonprofit does not sell anything to the government. She is looking for federal funding, and she would like to learn what is open, who received money before, and how funds were passed on to smaller organizations like hers. She doubts that a procurement tool has anything for her.

GovTribe's listing in the Claude marketplace covers grants as well as contracts. It names four federal grant tools:

```
Search_Federal_Grant_Opportunities
Search_Federal_Grant_Awards
Search_Federal_Grant_Sub_Awards
Search_Federal_Grant_Programs
```

The names line up with her questions. Opportunities match her search for what is open, awards match past recipients, sub-awards match money passed onward, and programs match the funding programs themselves. These four are the only grant tools that GovTribe lists, and all of them are federal. She can reach them by adding GovTribe with the listing's "Add to Claude" button.